**Q: Our app has natural breakpoints, like the end of a game chapter. Can we have Claude summarize the history exactly then, without pausing play?**

Yes. On-demand compaction, a Messages API feature, replaces the earlier messages of a conversation with a summary that Claude writes when your application asks for it, so you choose the moment.

To avoid a pause, use its background compaction variant. The compaction request runs while the conversation continues on its full history, and the summary is swapped in when it arrives.

If you later prefer not to manage the timing, threshold compaction is the automatic alternative: once the conversation reaches a token threshold, the API summarizes older context inside the request.